**Q: I often have three or four Claude Code background sessions going in parallel, and their shell commands overwrite each other's temp files because they all pick the same filename. Is there a per-session location I can point them to?**

Use the `CLAUDE_JOB_DIR` environment variable. Claude Code sets it in each background session, the kind you manage in agent view (research preview), to that session's own `~/.claude/jobs/<id>` directory. Shell commands the session runs can write temporary files to `$CLAUDE_JOB_DIR/tmp` without colliding with parallel sessions:

```bash
echo "step 1 finished" > "$CLAUDE_JOB_DIR/tmp/progress.txt"
```

Two sessions running that same line write to two different files, since the variable resolves to a different directory in each. The `tmp` directory is removed when its session is deleted, so keep only temporary files there.